**`block_binding` in the Python SDK**

`block_binding` is the key inside the `thinking` argument that holds `prefix_mismatch_behavior`, a Claude API beta setting for thinking blocks that fail the prefix check (their `system`, `tools`, or earlier messages changed). In the Python SDK, pass it to `client.beta.messages.create` along with the beta header, then read `response.input_transformations`. This first turn sends no thinking back, so the array is empty.

```python
import anthropic

client = anthropic.Anthropic()

response = client.beta.messages.create(
    model="claude-opus-5-6",
    max_tokens=16000,
    thinking={
        "type": "adaptive",
        "block_binding": {"prefix_mismatch_behavior": "drop_block"},
    },
    messages=[{"role": "user", "content": "Is 2027 a prime number?"}],
    betas=["thinking-binding-controls-2026-08-01"],
)

print(len(response.input_transformations or []))
```